A third-grade teacher wants the headings on her students' science handouts to be words that eight-year-olds can read and act on, rather than planning jargon. The `k12-lesson-plan-creation` skill in Anthropic's anthropics/k12-teacher-skills repository, which builds standards-aligned lesson plans for Claude for Teachers, covers this in its science guidance. It tells Claude to write the section headings on science student pages in plain inquiry language, and gives two examples: "What do you notice?" and "Investigation". Claude is told to compose these headings directly in the document's sections. The instruction concerns student pages, while the teacher's lesson plan keeps its own structure, with parts such as "At a glance" and "Three-dimensional learning targets".